**Q: After `analyze_multiome` finishes, where is the joint embedding, and are clusters already computed?**

The embedding is in `mdata.obsm["X_MultiVI"]`, and clustering is already done. The pipeline, from the MultiVI reference of the scvi-tools skill in the bio-research plugin (anthropics/knowledge-work-plugins), saves the trained model's latent representation and then runs scanpy (`sc`) neighbors, UMAP and Leiden clustering:

```python
mdata.obsm["X_MultiVI"] = model.get_latent_representation()

sc.pp.neighbors(mdata, use_rep="X_MultiVI")
sc.tl.umap(mdata)
sc.tl.leiden(mdata)
```

The neighbor graph is built from `X_MultiVI`, the joint RNA and ATAC representation. The reference's usage example passes `"sample"` as the batch column and colors the UMAP by cluster and by sample:

```python
mdata, model = analyze_multiome(
    adata_rna,
    adata_atac,
    batch_key="sample"
)

sc.pl.umap(mdata, color=['leiden', 'sample'])
```